**Q: A colleague told me the Claude Code Base Action only works with an Anthropic API key. I have a Claude Code OAuth token. Am I stuck?**

Your colleague is mistaken. The Claude Code Base Action can authenticate with an OAuth token instead of an API key. Store the token as a secret and pass it to the `claude_code_oauth_token` input in place of `anthropic_api_key`:

```yaml
- name: Run Claude Code with OAuth token
  uses: anthropics/claude-code-base-action@beta
  with:
    prompt: "Update dependencies"
    claude_args: '--allowedTools "Bash(git:*),Read,Glob,Grep"'
    claude_code_oauth_token: ${{ secrets.CLAUDE_CODE_OAUTH_TOKEN }}
```

The other inputs, such as `prompt` and `claude_args`, are written the same way as in a step that uses an API key.